**On our Claude Code self-hosted runner, the `SessionEnd` hook launches a background program and sometimes overruns its time limit. Lately the program dies as well. Is that intended?**

It is. Claude Code 2.1.333 changed the self-hosted runner so that a `SessionEnd` hook that passes its time limit also ends the background programs it started. This applies on some Linux hosts, so you may not see the same result on every machine. On an affected host, putting a program in the background doesn't protect it when the hook overruns. The changelog gives two ways to deal with this: have the hook finish in time, or use the post-session hook.